**List External Keys on Claude Platform on AWS**

On Claude Platform on AWS, List External Keys is reached at `https://aws-external-anthropic.$AWS_REGION.api.aws/v1/organizations/external_keys`. The request is signed with SigV4, the AWS request signature, through curl's `--aws-sigv4` option, with the access key ID and secret passed in `--user`. It also sends the session token in `x-amz-security-token` and a workspace ID in `anthropic-workspace-id`.

```bash
curl https://aws-external-anthropic.$AWS_REGION.api.aws/v1/organizations/external_keys \
    -H 'anthropic-version: 2026-10-21' \
    --aws-sigv4 "aws:amz:$AWS_REGION:aws-external-anthropic" \
    --user "$AWS_ACCESS_KEY_ID:$AWS_SECRET_ACCESS_KEY" \
    -H "x-amz-security-token: $AWS_SESSION_TOKEN" \
    -H "anthropic-workspace-id: $ANTHROPIC_AWS_WORKSPACE_ID"
```